Best practices for MCP (Model Context Protocol) server prompts, which are sets of user and assistant messages offered to clients, cover five points. Make each prompt relevant to the server's purpose. Test it thoroughly before deployment. Write clear, specific instructions. Design it to work well with the available tools. Consider what arguments users will need to provide.